**`--append-system-prompt` on a resumed Claude Code conversation**

Passing different `--append-system-prompt` text when you resume a Claude Code conversation would change the system prompt, as would a Claude Code upgrade. By default, though, the resumed conversation keeps the system prompt it started with, so its history still sits behind the same prompt. The change takes effect once the conversation is compacted or in a new conversation. Cases also exist where Claude Code rebuilds the prompt on every request instead.